**Which values must my back end have on hand before it can start a Claude Linked billing approval, and how does auth.claude.com tell what kind of request it is?**

The approval starts with a pushed authorization request, which your back end sends to `https://auth.claude.com/v1/oauth/par`. Linked billing is in beta under Claude Platform OAuth. The request carries:

- your app's client ID and a client assertion (a JWT that authenticates the app)
- the customer's user profile ID
- the scope, `billing:attribution`
- your registered redirect URI
- the `state` value
- a code challenge made from the PKCE code verifier

Two more fields mark it as a Linked billing request:

```json
"connection_type": "organization_shared",
"connection_auth_target": "platform"
```